**True or false: four claims about Managed Agents memory stores**

Memory stores are the beta Claude Managed Agents feature that preserves an agent's knowledge across sessions. Judge each claim before reading its answer.

*Claim 1: An agent on Amazon Bedrock finds its memory store as a directory mounted in the sandbox.*
False. On Bedrock the service runs memory tools, and the agent reaches the store through them. AWS's documentation describes the setup.

*Claim 2: Support for all models on Claude Models on Google Cloud (Anthropic managed) means that every session there can use a store.*
False. Model coverage is complete on that platform, but environment coverage is not. Sessions running on self-hosted environments have no memory store support on Claude Models on Google Cloud (Anthropic managed).

*Claim 3: Sending both beta headers on Google Cloud is a safe way to cover session calls and memory calls with one setting.*
False. On Claude Models on Google Cloud (Anthropic managed), a memory store call that includes `managed-agents-2026-04-01` as well as `agent-memory-2026-07-22` is rejected with a 400 error. Memory store requests there take `agent-memory-2026-07-22`, while session endpoints take `managed-agents-2026-04-01`.

*Claim 4: Memory stores are not eligible for HIPAA, and removing them from an agent leaves that status as it was.*
True. The lack of HIPAA eligibility extends to all Managed Agents sub-features, so memory stores are one case of a general status. This differs from zero data retention (ZDR), where memory stores are also ineligible but an exception exists for self-hosted Managed Agents under Legacy ZDR.